The branch that should show "we couldn't help with that one" never runs in a locksmith trade school's study bot. The Ruby code tests `message.stop_reason == "refusal"`, and declined requests slip through as if they were normal answers.

The comparison uses the wrong type. In the Anthropic Ruby SDK for the Claude API, a refused response is detected by comparing `stop_reason`, the field that says why the response ended, with the Symbol `:refusal`. A refused message also includes `stop_details`, structured information about the refusal, and the recommended pattern confirms that it is present before reading from it:

```ruby
if message.stop_reason == :refusal && message.stop_details
  puts "Category: #{message.stop_details.category}"
  puts "Explanation: #{message.stop_details.explanation}"
end
```

With the String swapped for the Symbol, the study bot can enter this branch and display its notice. The `category` value may be `nil`, so the notice should not depend on it.